**Steering a TRES Finance rollup analysis**

A user who cares about certain wallets or asset classes, such as "just stablecoins", can limit the rollup analysis to them; otherwise every wallet and every non-spam asset class is included. Hints such as "group ETH transfers by methodId" or "focus on gas fees" can guide clustering, though none is required. Claude restates the scope in a short confirmation and starts working. These choices make up the scope step, Step 0, of the TRES Finance plugin's tres-rollup-rules skill.